**Terse one: which keys in `cma-values.yaml` switch self-hosted Claude Managed Agents sandboxes to my `runc` class? Cluster is Amazon EKS.**

Two keys under `runtimeClass`:

```yaml
runtimeClass:
  name: runc
  create: false
```

`cma-values.yaml` is the sandbox values file that you pass to the sandbox Helm chart. Setting `name` to `runc` points sandboxes at the RuntimeClass that you created for `runc`, the standard container runtime. On Amazon EKS, `create: false` stops the chart from creating a class of its own. The values are applied when you install or upgrade the chart. On an existing EKS install, that upgrade removes the `gvisor` class, so finish with the sessions that use it before you run it.